**Minutes: platform guild meeting on managing Claude WIF from several stacks**

*Topic.* Five teams use Workload Identity Federation (WIF) on Claude Platform. Their service accounts (`svac_...`), federation issuers (`fdis_...`) and federation rules (`fdrl_...`) were all made by hand in the Claude Console with the **Connect workload** wizard. The guild wants them in infrastructure as code.

**1. Rebuild or adopt?** One attendee proposed creating fresh copies from code. The guild rejected this. Resources that the wizard made are to be listed through the Claude Admin API and imported into infrastructure-as-code state. A Python snippet was shared for the listing:

```python
import anthropic

client = anthropic.Anthropic()
for sa in client.organization.service_accounts.list(limit=20):
    print(f"{sa.id}: {sa.name}")
```

**2. Accessors per team.** Each representative recorded where the three resources sit in their SDK.

- Go and C# teams: `client.Organization.ServiceAccounts`, `client.Organization.Federation.Issuers`, `client.Organization.Federation.Rules`.
- PHP team: `$client->organization->serviceAccounts`, `$client->organization->federation->issuers`, `$client->organization->federation->rules`.
- Java team: `client.organization().serviceAccounts()`, `client.organization().federation().issuers()`, `client.organization().federation().rules()`.
- Rust team: the Java chains for issuers and rules, with `client.organization().service_accounts()` for service accounts.

**3. Shell access.** Operators who prefer a terminal will use the `ant` CLI, whose matching commands are `ant organization:service-accounts`, `ant organization:federation:issuers` and `ant organization:federation:rules`. It was noted that the CLI authenticates as the SDKs do. It sends the access token found in `ANTHROPIC_AUTH_TOKEN`, and inside an automated workload it carries out the federation exchange without extra code.

*Actions.* Each team lists its resources with an `org:admin` OAuth token, sends the IDs to the guild and imports them before the next meeting.